Moving a live conversation from Claude Sonnet 5.6 to Claude Opus 5.6 is not a chance to tidy up old messages or rewrite the system prompt. Earlier turns need to remain intact across the change of model, just as they do within one model. Both Claude Sonnet 5.6 and Claude Opus 5.6 apply this requirement, under which the Claude API checks that `system`, `tools`, and messages before a resent thinking block match what came before. The requirement is the append-only rule, enforced by the prefix check.